Adaeze administers API credentials for a retail group with a parent organization and several organizations beneath it. One team asks for a key to read flagged Claude messages, and she wants to know which permission it needs and whether an existing key could serve.

The team will call Get Review Item, `GET /v1/compliance/review/items/{item_id}`, a beta endpoint of the Compliance API in the Claude API. A Compliance Access Key needs the `read:compliance_review_items` scope for this call.

Her group's structure gives her an alternative. A key of a parent organization, or of an organization under one, can use `read:compliance_user_data` or `read:org_audit` instead. If one of her existing Compliance Access Keys in the group already holds either scope, it satisfies the scope requirement. Those two substitutes apply only to keys in such a parent arrangement.